A fix is not promised to someone who reports a vulnerability in Anthropic's plugin for financial advisors. A HackerOne report will get to Anthropic's security team, but any repair to the repository is "best effort and not guaranteed." Anthropic also describes the repository as a reference implementation that it does not actively monitor. These terms appear under the Response heading of the Claude for Financial Advisors security policy.